A copywriter has finished a 76-word script for a meal-kit ad and needs to know how many clips it becomes and where to cut it.

The first step of the QuickDesign skill's UGC video pipeline is to count the script's words. Each Seedance 2.0 segment lasts a whole number of seconds from 4 to 15 and fits about 30 words at a natural pace of 2 words per second. At that rate, 76 words come to roughly 38 seconds, or three segments.

The cuts go at sentence or beat boundaries, so that each segment lands tight with no padding. The segments do not have to be equal: the pipeline allows the final one to be shorter, for example 8s for a punchy CTA (call to action). If the sentences fall that way, her script could run 15, 15 and 8 seconds.